An owner who worries that a new security check will break the skills and plugins already in use in a Claude Enterprise organization can expect them to continue running. Anything present before the check was switched on is left unscanned and stays functional. This is how skill and plugin scanning, Claude's check for malicious content in third-party skills and plugins, treats existing items.